**Q: Our team wants a slash command that everyone working on one project can use. Where should it live in Claude Code?**

That is a project command. According to the command-development skill in Anthropic's plugin-dev plugin, project commands are Markdown prompt files stored in `.claude/commands/` and shared with the team. Their scope is that specific project only, and `/help` shows them with the label "(project)". The skill recommends them for team workflows and project-specific tasks.

One caveat applies: the same skill calls `.claude/commands/` a legacy format and says new skills should use the `.claude/skills/<name>/SKILL.md` directory format. It adds that the two formats are loaded identically and differ only in file layout.